**If I put my deploy tool on the `auto` policy, someone on my team still signs off on each call, right?**

No. In Claude Managed Agents, the `auto` permission policy lets the server evaluate each tool call, and it is not a human checkpoint. A call that the server determines to be safe runs before any person sees it, and its effects may not be reversible. When a person has to review a tool's calls before they run, give that tool the `always_ask` policy, which pauses the call for your approval. You can mix the two, as in this agent toolset entry that keeps `auto` as the default and holds every `bash` call:

```json
{
  "type": "agent_toolset_20260401",
  "default_config": { "permission_policy": { "type": "auto" } },
  "configs": [
    { "name": "bash", "permission_policy": { "type": "always_ask" } }
  ]
}
```